**Converse, InvokeModel and AWS GovCloud: resuming Claude turns on Bedrock**

A service that reaches Claude through Converse on Amazon Bedrock (bedrock-runtime) can't use pause and resume there, because on bedrock-runtime the feature works only through InvokeModel. In AWS GovCloud, neither Amazon Bedrock nor bedrock-runtime offers it. Besides those two Bedrock options, the capability exists on Microsoft Foundry, on the Anthropic managed and Google managed variants of Claude Models on Google Cloud, on Claude Platform on AWS, and on the Claude API. Its name is Resumable Messages, and all of these platforms offer it as a beta.